**Setting a custom relaunch window in a proxy-only profile**

*Our Claude Desktop laptops are on the Enterprise Admin Console, and their managed profile only carries the network proxy keys. I want something other than 24 hours for the relaunch window. I assume adding `relaunchEnforcementHours` to the profile is all it takes?*

Add two keys, not one. To use a value other than the 24-hour default, set both `relaunchEnforcementHours` and `configRecheckIntervalMinutes` in the managed profile, alongside the proxy keys. Changing the value in the console doesn't help, because a device with only proxy keys in its profile ignores the console's `relaunchEnforcementHours`. If you would rather manage both keys from the console, add `forceLoginOrgUUID` to the profile instead, and expect it to limit sign-in on the device to your organization.